Changes to "Email updates from Anthropic," the Claude Enterprise setting for Anthropic's emails to members about new features, tips, and occasional offers, can take some time to take effect. After an Owner turns it off, members may still receive an email during that period. After an Owner turns it on, the switch shows as on right away, but the change itself can take longer.